**Q: I belong to two organizations on Claude Platform. After one `ant auth login`, shouldn't I be able to list agents from both?**

No. The interactive login in Anthropic's `ant` CLI mints a token bound to a single organization and to at most one workspace. The Claude API then shows only the resources belonging to that workspace, so agents, sessions and files from your other organization, or from a sibling workspace in the same organization, stay out of view.

Run `ant auth status` to see the active workspace. To reach the second organization, log in again under a separate named profile (a saved login) and choose that organization and workspace in the browser picker:

```sh
ant auth login --profile second-org
```

Keep one profile for each workspace that you work in.